# Briefing: What the Zoom Plugin Records About Virtual Agent on Android

The Zoom plugin is a partner-built Claude plugin in Anthropic's knowledge-work-plugins repository on GitHub. It helps with planning, building and debugging Zoom integrations. Its virtual-agent skill includes an Android reference map, a short file that lists Zoom's core documentation for Virtual Agent on Android and then records three patterns observed in the sample implementations. The three are observations about sample code, and they all concern the bridge, meaning the link between JavaScript and the native Android code.

**One contract across two languages.** The samples include Java and Kotlin implementations, and the map notes that both follow the same bridge contract. The choice of language did not change the contract in the samples observed.

**Command routing.** The map finds that the routing of bridge commands centers on `commonHandler` JSON payloads. A developer reading the samples to learn how commands are dispatched would look at those payloads.

**Handoff events.** For `support_handoff` events, the map records a direction of travel: JavaScript emits the event, and the native layer consumes it.

Alongside these observations, the map points to four pages of Zoom's developer documentation:

- Get started: https://developers.zoom.us/docs/virtual-agent/android/get-started/
- Integration scenarios: https://developers.zoom.us/docs/virtual-agent/android/integration-scenarios/
- JavaScript events: https://developers.zoom.us/docs/virtual-agent/android/javascript-events/
- Resources: https://developers.zoom.us/docs/virtual-agent/android/resources/

The file is stored in the repository at `partner-built/zoom-plugin/skills/virtual-agent/android/references/android-reference-map.md`.